**`fast_mode_state` and `fast_mode_disabled_reason` on the init message**

`fast_mode_state` is an optional field of `SDKSystemMessage`, the system initialization message in the TypeScript Agent SDK, and it reports the fast mode state of the session. Its companion `fast_mode_disabled_reason` applies when something blocks fast mode: the value names the check that did the blocking. Reading `fast_mode_disabled_reason` requires Claude Code v2.1.219 or later.

```typescript
fast_mode_state?: FastModeState;
fast_mode_disabled_reason?: FastModeDisabledReason;
```